**Spot the error: five setups for Claude Models on Google Cloud (Anthropic managed)**

Each setup targets the Anthropic-operated Claude API reached through a Google Cloud project, using a beta SDK client. Each contains one mistake.

**1. Rust:** `cargo add anthropic --features google_cloud`
The feature takes a hyphen: `cargo add anthropic --features google-cloud`, followed by `anthropic::platforms::google_cloud::Client::from_env()?`. The underscore form belongs to Python's install, `pip install -U "anthropic[google_cloud]"`, which leads to `from anthropic import AnthropicGoogleCloud` and `AnthropicGoogleCloud()`.

**2. TypeScript:** the code calls `new AnthropicGoogleCloud()`, but no Google Cloud package was installed.
The class ships in its own package. Run `npm install @anthropic-ai/google-cloud-sdk` and add `import { AnthropicGoogleCloud } from "@anthropic-ai/google-cloud-sdk"`.

**3. Go:** one file imports `github.com/anthropics/anthropic-sdk-go/v2/googlecloud`, while others import from `github.com/anthropics/anthropic-sdk-go`.
Mixed module paths don't compile. Move every import to `/v2` (`go get github.com/anthropics/anthropic-sdk-go/v2`), or keep the bare path at v1.83.0 or later with `github.com/anthropics/anthropic-sdk-go/googlecloud`.

**4. C#:** the developer copied the Python class name and wrote `new AnthropicGoogleCloud()`.
The C# class ends in `Client`. After `dotnet add package Anthropic.GoogleCloud`, write `using Anthropic.GoogleCloud;` and `new AnthropicGoogleCloudClient()`.

**5. Java:** `com.anthropic:anthropic-java` is current, and `com.anthropic:anthropic-java-google-cloud` is a release behind.
Both artifacts are required and should match at the latest version. The client then comes from `AnthropicOkHttpClient.builder().backend(GoogleCloudBackend.fromEnv()).build()`, with `GoogleCloudBackend` imported from `com.anthropic.googlecloud.backends`.